An IT developer at a marketing agency is scripting onboarding. Each new hire should join the organization and get access to just one client's workspace, and the script's draft calls Anthropic endpoints to add the person in both places.

On Claude Platform on AWS, the Anthropic-operated service reached through an AWS account, that job belongs to AWS IAM. Parts of the Admin API aren't available there, and organization membership is handled in IAM. Adding users to individual workspaces or removing them isn't available either. Access comes from IAM policies that grant or deny a workspace ARN, which has this format:

```text
arn:aws:aws-external-anthropic:{region}:{account-id}:workspace/{workspace-id}
```

The last segment is the `wrkspc_`-prefixed workspace ID, the same value sent in the `anthropic-workspace-id` header. The onboarding script should apply a policy naming that client's workspace ARN.